**Channel instructions** is a field on a channel's Configure page in Claude Tag, the page on claude.ai where members adjust how Claude works in that Slack channel. The field holds standing guidance for the channel. Its contents outrank channel memory, which is the set of facts Claude saves while working in the channel, so guidance written in this field carries more weight than something Claude was told to remember.